Within the Claude Opus 4 family, some versions map straight to a Claude API model ID and others need a substitute. Opus 4.8, Opus 4.7 and Opus 4.6 resolve to `claude-opus-4-8`, `claude-opus-4-7` and `claude-opus-4-6`. Opus 4.1 and Opus 4 (also called 4.0) are retired on the Claude API, and the suggested model for both is Claude Opus 5.6, `claude-opus-5-6`.